The director of a hospital network's research and marketing departments wants Claude activity for just her two departments, not the whole organization. Her administrator has both set up as RBAC (role-based access control) groups.

The Get Activity Summaries endpoint in the Claude API's beta organization analytics, available on Claude Enterprise with a `read:analytics` key, can scope its daily series through the `filter[]` parameter. Filters are written as `dimension:value`, and `rbac_group_id` is the only supported dimension. Repeating the parameter ORs across groups, so members of either group are included:

```bash
curl -G https://api.anthropic.com/v1/organizations/analytics/summaries \
    -H "Authorization: Bearer $ANTHROPIC_API_KEY" \
    -d 'starting_date=2026-09-01' \
    -d 'filter[]=rbac_group_id:{id}' \
    -d 'filter[]=rbac_group_id:{id}'
```

Each `{id}` is replaced with one group's id. A request may carry at most 100 filter entries. Org-wide seat and invite fields, and adoption rates derived from them, are null on the scoped rows.